At the end of each sprint, QA analyst Rosa sorts her test runs against the Claude API's `/v1/sessions` endpoints into two piles: throwaway runs to get rid of, and notable ones to file away. She wants her TypeScript cleanup script to treat the piles differently.

The Anthropic TypeScript SDK offers both actions in the beta namespace `client.beta.sessions`:

```ts
client.beta.sessions.delete(sessionID, { ...params });
// DELETE /v1/sessions/{session_id}
// -> BetaManagedAgentsDeletedSession

client.beta.sessions.archive(sessionID, { ...params });
// POST /v1/sessions/{session_id}/archive
// -> BetaManagedAgentsSession
```

For the throwaway pile she calls `delete`, a DELETE request that returns `BetaManagedAgentsDeletedSession`. For the other pile she calls `archive`, a POST to the session's `/archive` path that returns a `BetaManagedAgentsSession`. Each method takes the session ID as its first argument.